**`thread_not_found`: check the last response and the clock**

`thread_not_found` is the 404 code for a message thread (Claude API beta) that a continue request can't extend. Look at the previous response first. The code is returned when that response:

- was written by a fallback model,
- contains a `compaction` block,
- is still generating, or
- was served but not stored, such as one ending in a tool call cut off by `max_tokens`.

Expiry of the thread produces the same code.